**Q: I'm writing a parser for Zoom API errors. My understanding is that an ordinary error has a code and a message, and validation failures add a per-field list. Correct?**

Correct. The REST API common-errors reference in the partner-built Zoom plugin for Claude describes a standard error body as a numeric `code` plus a `message`:

```json
{
  "code": 300,
  "message": "Descriptive error message"
}
```

A validation error uses code 300 with the message "Validation Failed." and adds an `errors` array. Each entry in the array has a `field` and a `message`, such as "Invalid field.":

```json
{
  "code": 300,
  "message": "Validation Failed.",
  "errors": [
    {
      "field": "field_name",
      "message": "Error description"
    }
  ]
}
```

Since the standard shape has no `errors` array, your parser should check for it before reading it.